**While the transcripts problem gets sorted out, is there a smaller attach I can send?**

*My Claude Admin API attach request names buckets in both `safeguards_storage` and `transcripts_storage`. It returns a 400 about the second one, and nothing was attached at all.*

Yes. A failed check changes nothing, which is why `safeguards_storage` wasn't attached either. Send the same request with `transcripts_storage` removed. This fallback is open for any of the errors that refuse the bucket in that field, including the `transcripts_support` and `already_registered` checks. If Anthropic accepts it, only `safeguards_storage` is attached. Acceptance isn't guaranteed: the reduced request can return `transcripts_storage_required`, in which case use a bucket that can receive Transcripts and Safety Cases, or contact your Anthropic account team. Enterprise Frontier Safeguards is in beta.